New hires ask an onboarding buddy questions throughout their first month, and the developer wants week-one chatter summarized while yesterday's answers remain exact. She read that Claude Opus 5.6 supports this on Microsoft Foundry, but her deployment is the one hosted on Azure. Foundry has two listings for keep-tail compaction, the Messages API beta (`compact-2026-09-04`) that sends recent turns verbatim after a summary of older ones, and they differ.

Microsoft Foundry (hosted on Azure) supports seven models: Claude Opus 5.5, Opus 5, Opus 4.8, Sonnet 5.6, Sonnet 5.5, Sonnet 5 and Haiku 5.5. Microsoft Foundry (hosted on Anthropic) has the longer list, and that is where Opus 5.6 appears, along with Opus 4.7, Opus 4.6, Sonnet 4.6 and Fable and Mythos models. To stay on the Azure-hosted option, she picks one of the seven, such as Claude Opus 5.5.